**"Learn to work agentically" in AI Fluency for Scientists (beta)**

"Learn to work agentically" is the part of the Claude Academy course AI Fluency for Scientists (beta) that teaches how to hand a whole workflow to an AI and how to know whether the result can be trusted. It contrasts this with a chat, where you direct every step and so save time only while you are there. It produces a tested skill that does part of your work the way you would, and an agent that reports on your field every week.